"Limited to billing customers" is a restriction that Anthropic can place on an organization that uses Linked billing (Claude Platform OAuth, beta). An organization under this limit can't use Message Batches, Claude Managed Agents or billable code execution. Those three are the features that can't bill a customer. Without the limit, your organization can use them and pays for them itself.